Kwame, a solutions engineer at a property management company, has had Claude draft a lease template full of tags. Now he wants to go one step further and have Claude render the template too, so that he can look at the result.

He has been using the Carbone Skill, the official reference for the Carbone declarative templating language in the Claude plugin marketplace. With the skill installed, Claude can design Carbone templates and embed Carbone tags into generated documents. Rendering carries a condition: according to the listing, Claude can also render templates via the Carbone API when the skill is paired with the Carbone MCP server. Kwame therefore needs both pieces, the Carbone Skill and the Carbone MCP server. With the two paired, he can ask Claude to render his lease template through the Carbone API.